**Comparison: what "Custom tier" means depending on where you run Claude**

The words **Custom tier** carry two meanings for Claude API limits, and confusing them leads to a wrong budget assumption.

| | Organization on the Custom usage tier | Organization on Claude Platform on AWS or Claude Models on Google Cloud (Anthropic managed) |
| --- | --- | --- |
| What "Custom" is | The actual usage tier | A label the Claude Console shows to every organization, whatever its tier |
| Monthly spend cap | None | The Start, Build and Scale caps still apply |
| Changing limits | Arranged with the account team | Raising the cap can work differently by platform |

A monthly spend cap is the maximum an organization can spend on the API each calendar month. The three capped tiers are Start at $500 USD, Build at $1,000 USD and Scale at $200,000 USD. On the two cloud platforms in the right-hand column, the way spend is counted can differ too, so the platform-specific spend limit guidance should be consulted.

The label appears on the Console's Rate limits page (`platform.claude.com/spending/rate-limits`), which normally reports an organization's tier and current limits. Its companion, the Spend limits page (`platform.claude.com/spending/spend-limits`), is where the Console shows the monthly cap and accepts a spend limit of the organization's own.

Claude Platform on AWS has further particulars. The documented Claude API rate limits hold there, while billing and limit management are handled differently. Fast mode is not available on Claude Platform on AWS, so an application that depends on fast mode cannot count on it in that deployment.